On Monday morning, Ingrid's restaurant-chain staff app began failing on every question about allergens. The logs showed a 404 error from the Claude API. The code had not changed, but a colleague had cleaned up stored documents on Friday after uploading a revised allergen guide.

The app uses the Files API, the part of the Claude API that stores files, and sends a short file ID in place of the guide. A request that names the file ID of a deleted file fails with a 404 error. Her colleague had deleted the old guide while the app was still sending its ID.

The deleted file can't be recovered, so Ingrid switches the app's requests to the revised guide's file ID. For future updates, the order is to upload the new file, switch requests to its ID, and delete the old file last.